**How do I build one "halt everything" button for a multiagent session?**

*We run Claude Managed Agents with a primary thread and several subagent threads. For an emergency stop, do I have to loop over the threads and interrupt each one?*

No loop is needed. A `user.interrupt` event that omits `session_thread_id` reaches every non-archived thread in the session, and the primary thread is one of them. In the TypeScript SDK:

```ts
// Every non-archived thread, primary included
await client.beta.sessions.events.send(sessionId, {
  events: [{ type: 'user.interrupt' }],
});

// A single thread
await client.beta.sessions.events.send(sessionId, {
  events: [{ type: 'user.interrupt', session_thread_id: threadId }],
});
```

The bare form is therefore the wrong tool when you want one thread stopped, even if that thread is the primary: pass the target's `session_thread_id` instead. An interrupt sent while the session is paused at its budget is accepted and ignored.